**Run the tool or throw the output away?**

*First time wiring tools into a Claude API app in TypeScript, and I also give Claude a schema to follow. How do I know when to execute something and when to leave everything alone?*

Read `stop_reason` on the Messages response, the field that reports why generation ended. Two values answer your question, and they point in opposite directions.

`tool_use` means Claude wants to call a tool, so your application executes it and continues. `schema_enforcement_failed` means the output never matched your schema, so your application discards the output and runs no tools.

```typescript
if (response.stop_reason === "tool_use") {
  // execute the tool, then continue
} else if (response.stop_reason === "schema_enforcement_failed") {
  // discard the output, run no tools
}
```